**Q: My Claude Code context is basically full, yet `/compact` says "Not enough messages to compact." Surely that's a bug? There's clearly plenty to compact.**

It isn't a bug. The `/compact` command in Claude Code summarizes the conversation to reduce context size, and the message `Not enough messages to compact.` means the conversation has too few turns to summarize. The number of turns and the amount of context used are separate things, so a full context doesn't guarantee that compaction can run. This situation can arise when a single large paste filled the context. For example, if you opened a session and pasted one very long log, the context may be full while the conversation still has too few turns for `/compact` to work with.